**Code review: two stop reason bugs in a Claude Messages API client (Python SDK)**

**Comment 1: the streaming handler looks at the wrong event.**

```python
for event in stream:
    if event.type == "message_start":
        log_stop_reason(event)  # team helper
```

`stop_reason`, the field explaining why generation ended, is `null` in `message_start`. Only `message_delta` supplies the value. Please read it from the delta and confirm that it is set:

```python
with client.messages.stream(
    model="claude-opus-5-6",
    max_tokens=1024,
    messages=[{"role": "user", "content": "Hello!"}],
) as stream:
    for event in stream:
        if event.type == "message_delta":
            stop_reason = event.delta.stop_reason
            if stop_reason:
                print(f"Stream ended with: {stop_reason}")
```

**Comment 2: the tool loop drops Claude's turn.**

```python
if response.stop_reason == "tool_use":
    tool_results = execute_tools(response.content)  # our tool executor
    messages.append({"role": "user", "content": tool_results})
```

The assistant message holding the tool calls is missing. A manual loop appends two messages, assistant first:

```python
if response.stop_reason == "tool_use":
    tool_results = execute_tools(response.content)
    messages.append({"role": "assistant", "content": response.content})
    messages.append({"role": "user", "content": tool_results})
else:
    return response
```

After the appends, the loop calls `client.messages.create` again with the updated `messages` and the same `tools`.

**Comment 3: the final response needs inspection.**

The `else` branch returns on every stop reason besides `tool_use`, so the caller can receive a `refusal`, meaning Claude declined to respond. Add handling for it. A refused request can be retried on a fallback model, and that retry can run either server-side or in this client.